# Requirements trace: scheduler settings for a `postgres` deployment of self-hosted Claude Managed Agents

A team is specifying a self-hosted Claude Managed Agents deployment with `store.backend: postgres`. Each requirement maps to a setting and a decision.

**R1. Each server runs up to 200 turns at once.** Set `scheduler.max_concurrent_turns` to `200`, up from `128`. The minimum is `1`. Don't use `limits.max_active_sessions` (default `64`) for this, because it works only with `store.backend: memory`.

**R2. Subagent turns have room of their own.** R1 already covers this. The server keeps extra slots for subagent turns alone, numbering a quarter of `scheduler.max_concurrent_turns` and at least `4`.

| `scheduler.max_concurrent_turns` | Extra subagent slots |
| --- | --- |
| `8` | 4 (the floor, since a quarter is 2) |
| `128` (default) | 32 |
| `200` | 50 |

**R3. A server with spare capacity looks for waiting work four times a second.** Set `scheduler.claim_poll_interval` (`CMA_SCHEDULER__CLAIM_POLL_INTERVAL`) to `250ms`. This `postgres`-only setting is how often a server with a free turn slot looks in the database. The default is `1s`, and the shortest permitted interval is `50ms`.

**R4. The first tool call of a coding session waits as little as possible.** Keep `scheduler.sandbox_claim` at its default, `immediate`, which lets a worker start the sandbox as soon as the session is created. The team considered `tool_call`, which holds the sandbox back until the first tool call that needs one, so that sessions with no such call use no sandbox. Nearly all of this team's sessions use sandbox tools, so little would be saved.